A cleanup bot at a moving company reads server errors and carries out simple suggested fixes. During a downgrade of the quote-writing agents' server, it finds an error saying to delete a stored tool credential, and it asks a human to approve.

If the credential is a `wag` credential whose record was saved before the rollback, the human should decline. `wag` credentials belong to workload authorization grants, a beta feature of self-hosted Claude Managed Agents that gets each agent an OAuth access token for an MCP server. Operators save the API's record of every active one before rolling back.

Each credential with a saved record stays in place, and so does the vault that holds it, even when an error says to delete the credential. Deleting or archiving a `wag` credential or its vault leaves running sessions calling the MCP server with another credential or none.